**Q: Rust and Java shop. Where does the Okta token plug into Anthropic's SDKs for those two?**

Rust takes it through `.identity_token()`, and Java through `IdentityTokenConfig`. For Workload Identity Federation (WIF), every Anthropic SDK names this option in its own way, so don't assume one spelling carries over:

| SDK | Option for the Okta token |
|---|---|
| Rust | `.identity_token()` |
| Java | `IdentityTokenConfig` |
| Go | `option.WithFederationTokenProvider()` |
| C# | `IdentityTokenProvider` |
| PHP | `identityProvider` |
| TypeScript | `identityTokenProvider` |
| Python | `identity_token_provider` |

The token is the JWT that your workload obtains from Okta's token endpoint. Where the option takes a token provider, the SDK calls that provider whenever the Anthropic access token approaches expiry, and the provider should supply a fresh Okta token each time.